The refund policy for paid Claude plans treats all payments as non-refundable by default. It has three exceptions: refunds that Anthropic's Consumer Terms of Service expressly provide for, refunds required by law, and cases of fraud. A payment that falls under none of the three is not returned. When the Terms of Service define a payment as refundable, the subscriber can log in and ask for the money back through the "Claude Refund Request" option in the support messenger.